The system prompt is included when the Messages API checks a conversation against its compaction trigger, the token count at which compaction at a token threshold summarizes the conversation. The check measures the whole prompt, so tokens read from the prompt cache and tokens written to it are counted as well. Anthropic confirmed the system prompt's share on Claude Haiku 5.5 by running three extra sessions that paired a 22,000-token system prompt with a trigger of 50,000 tokens.